Director mode is the feature of OpenArt, an AI video agent platform powered by Claude, that takes a project from idea to final cut. OpenArt's Claude Marketplace listing presents it under the heading "Produce end to end" and says it creates ads, brand films, series, social content and product launch videos. The listing also says that characters, products and brand details stay consistent in what Director mode creates.